**Q: My understanding is that anything I skipped gets shown to me again before ai-governance-legal saves my profile. True?**

True. Before writing the practice profile, the cold-start-interview skill of the ai-governance-legal plugin (Anthropic's claude-for-legal repository) tells Claude to review the interview and list any questions that were skipped or answered with placeholders. The wording it gives is: "Before I write your configuration, here's what's still open: [list]. Want to fill any of these now, or leave them as placeholders?" Claude is then to wait for your answer. The skill forbids writing a profile with silent gaps, so that each placeholder reflects a deliberate choice you made to skip, not a question that scrolled past.